**New to Claude Managed Agents here. What's the minimum I have to pass to create a session in Python, and if I've updated my agent a few times, which version do I get?**

Two IDs are required: one for the agent and one for the environment, both of which you create beforehand. With the Python SDK, where `agent` and `environment` are those existing resources, the beta call looks like this:

```python
session = client.beta.sessions.create(
    agent=agent.id,
    environment_id=environment.id,
)
```

Agents are versioned resources. Because `agent.id` is passed here as a plain string, the session is created with the latest version of the agent. To get a particular version instead, pass `agent` as an object that includes a `version`.